Formatting code in the anthropic-sdk-go repository takes a single command, `./scripts/format`. Anyone contributing to the library, which gives Go applications access to the Claude API, can run that script to format the code. The formatter that the Anthropic SDK for Go relies on, according to its contributing guide, is the standard gofmt.